Knowledge bases, prompt management systems and robust security controls are needed in addition to the language model itself when building effective AI applications, in the view of Brex software engineer Jin Shao. Having them in one place lowered Brex's integration overhead, Shao said in an Anthropic case study. The service Shao credited with providing them is Amazon Bedrock, in which Brex runs Claude.